**Guarding a map-annotation tool against silent shrinking**

A tool asks Claude Opus 5.6 where landmarks sit on a scanned map and plots the answers on the full-size scan. If the scan exceeded the model's resolution limits, it was downscaled first, and the returned pixels describe the reduced version. The developer can have the Claude API refuse such an upload with an error, then resize it deliberately in the application. The marker on the image block that requests this rejection is `"oversized_image": "error"`.